**How do I keep the self-hosted Agent Proxy running on my Linux VM? I was planning to launch it as root from a startup script.**

Run it as a systemd service under the non-root `agent-proxy` account. For the self-hosted Agent Proxy (public beta), which serves Claude Code self-hosted runners, save the unit as `/etc/systemd/system/agent-proxy.service`. These lines of its `[Service]` block set the identity and the command:

```ini
User=agent-proxy
Group=agent-proxy
ExecStart=<the proxy account's claude> self-hosted-agent-proxy run
```

Swap the placeholder for the full path of that account's own `claude` install. If the account's home folder is `/var/lib/agent-proxy`, the path is `/var/lib/agent-proxy/.local/bin/claude`.

Check write access as well. Only root and the proxy's account may be able to change the proxy's program, its settings, and its request hooks.